**Came back to Claude Duet and found it had been sitting there waiting for me to say "yes" to something trivial. Fix?**

Set a standing rule. That means telling Claude Duet once which steps it may take on its own, so the work doesn't stall over a simple approval while you're away.

A standing rule doesn't remove every check-in: Claude Duet, the proactive agent, is still designed to check with you before taking high-risk actions. Build the rules up gradually as well. Begin with steps that are easy to undo, review how Claude Duet handles them, and add further rules as you look over its work.